Claude Platform on AWS delivers OpenTelemetry spans from IP addresses that can change. For that reason, an OTLP endpoint receiving those spans shouldn't rely on an IP allowlist to authenticate them. A request header should do the job. Headers are set on the destination, the configuration that names the endpoint and its credentials, as in this argument from the Python SDK's create call:

```python
headers={"authorization": "Bearer YOUR_OBSERVABILITY_API_KEY"},
```